A language-learning startup uses Claude for automatic lesson summaries and for a free conversation partner. The founder keeps hearing the terms "promptable" and "non-promptable" and wonders whether they affect her.

A promptable offering gives your own customers (end customers) open-ended instructions and output, while a non-promptable one reliably limits at least one of the two. The distinction comes into play when you offer end customers Enterprise Frontier Safeguards (EFS) or, on certain models, zero data retention (ZDR).

Three situations make it most important:

- You want to serve end customers who aren't eligible.
- Your product uses Claude in more than one way, such as a recap plus a chat.
- You plan to change what end customers can enter or see.

Her app matches the second situation, so if she offers EFS or ZDR, she classifies the summaries and the conversation partner separately.